The claude-tag-oncall charts reference (`references/charts.md`) tells Claude to render charts itself. Claude fetches the data with whatever tools the session holds, draws with a plotting library such as matplotlib, saves a PNG and uploads the file. When there are several images, they go in a single file-upload call, never one call per image. Chart source is never pasted into the conversation, because Slack renders none of it.